**A routing nickname that shrinks the session**

Olivia's engineering group exposes one nickname on its LLM gateway that routes to a large-capacity model. The provider accepts far more than 200K tokens, yet Claude Desktop sessions summarize their conversations around that mark.

The cause is the model ID. On an ID that it doesn't recognize, such as a routing alias whose `inferenceModels` entry doesn't set `behavesAs`, a session compacts near 200K tokens even when the provider accepts more.

If the model behind the alias accepts 1M-token requests, Olivia should declare the 1M context window. For models listed in `inferenceModels`, she sets a larger context window. For models discovered from the gateway, she marks the model as supporting 1M tokens in its model list and sets `modelPrefer1mContext`. Where she uses `supports1m` or marks the model, the gateway must accept `context-1m-2025-08-07` in the `anthropic-beta` header.